Why would a correct, nicely typeset proof still need another edit? A number theory postdoc asks this after a colleague suggests revising a solution that already looks finished.

The reference file `presentation_prompts.md` in Anthropic's math-olympiad plugin offers an answer. Its premise is that Aletheia's PDFs are beautiful and raw IMO output is not, so Aletheia's PDFs serve as its model of polish. Yet the file notes that the Erdős paper criticized even Aletheia's own output as "somewhat overkill; any f whose inverse is at most [X] would suffice, no need to take the double exponential." A weaker condition would have been enough. The plugin's presentation pass, a rewrite done by a fresh agent after the proof is verified correct, exists partly to remove this kind of excess. In the file's words, it is "where overkill goes to die."